Anjali is writing an activity log for an agent built on the TypeScript Agent SDK. Whenever Claude arranges to resume work after a delay, she wants to record how long it will wait and why. Her logger prints "undefined" for some entries, and she needs to know which values she can count on.

Those calls belong to the `ScheduleWakeup` tool, which fires a prompt once after a delay. Its input type is:

```typescript
type ScheduleWakeupInput = {
  delaySeconds?: number; // required unless stop is true
  reason?: string; // required unless stop is true
  prompt?: string; // required unless stop is true
  noop?: boolean;
  stop?: boolean;
};
```

`delaySeconds`, `reason` and `prompt` are required except when `stop` is `true`. A call with `stop: true` may omit all three, so her logger should check `stop` first and read the delay, reason and prompt only on the other calls. Both `noop` and `stop` are optional Booleans.